**Diagnosing three Zoom API limit failures**

If the daily limit runs out sooner than expected, the cause is that Zoom's Heavy and Resource-Intensive request categories draw on a shared quota. If DELETE calls collide with concurrency errors, sending them one after another for the same user resolves it. If meeting creation stops at 100 in a day, the per-user cap is responsible, and spreading the meetings over several hosts avoids it. These diagnoses appear in the "Common Gotchas" table of the Zoom plugin's rate-limiting guide in anthropics/knowledge-work-plugins.